**Q: I just created a telemetry destination for our organization. Does the Anthropic Rust SDK have a way to test it?**

Yes, there is a dedicated `test` method. Call `test(TelemetryDestinationTestParams)` on the beta accessor `client.beta().organization().telemetry_destinations()`. It sends `POST /v1/organizations/telemetry_destinations/{destination_id}/test`, where `destination_id` identifies the destination you want to test.

Awaiting the call returns a `BetaTelemetryDestinationTestResponse`. That is a different type from the `BetaTelemetryDestination` that `create`, `retrieve` and `update` return on the same accessor, so handle it separately in your code.

```rust
// params: TelemetryDestinationTestParams
// returns BetaTelemetryDestinationTestResponse
client.beta().organization().telemetry_destinations().test(params).await
```